The only IT administrator at a small architecture practice has a customized `manifest.xml` for the Claude Office add-in on her laptop and needs to get it to her colleagues. The file came from the claude-for-msft-365-install setup wizard, which configures the add-in to call an organization's own cloud instead of Anthropic's API.

She deploys it in the Microsoft 365 Admin Center:

1. Open `https://admin.cloud.microsoft/?#/Settings/IntegratedApps`.
2. Choose **Upload custom apps**.
3. Set App type to **Office Add-in**.
4. Choose **Upload manifest file (.xml) from device** and select `manifest.xml`. The Admin Center validates the file on upload.
5. On the Users screen, decide who gets the add-in.
6. Choose **Accept permissions**, then **Finish deployment**.

Step 5 needs thought. For a first deployment, the wizard advises **Just me** or a pilot group, and the assignment can be changed later without redeploying.